Toolpath files for a woodworking shop's CNC router can be very large, and a developer who lets Claude inspect them wants control over how much of a file is shown at once. Her request still declares `text_editor_20250429`.

The text editor tool gained a setting for this in `text_editor_20250728`, released July 28, 2025. That release added the optional `max_characters` parameter, which controls truncation when viewing large files. It also fixed some issues and was otherwise identical to `text_editor_20250429`. The parameter is compatible only with `text_editor_20250728` and later versions, so she has to change the type. In the Python SDK:

```python
client = anthropic.Anthropic()

response = client.messages.create(
    model="claude-opus-5-6",
    max_tokens=1024,
    tools=[
        {
            "type": "text_editor_20250728",
            "name": "str_replace_based_edit_tool",
            "max_characters": 10000,
        }
    ],
    messages=[
        {"role": "user", "content": "Check jobs/cabinet_door.nc for typos."}
    ],
)
```